On a whiteboard at a recruiting-software company, two questions are still blank: which customers can get the new safeguards option, and how many customer records the backend must create for Claude requests. The team has been treating them as unrelated tasks.

Both answers come from one input. When a company offers Enterprise Frontier Safeguards (EFS) to its own customers, known as end customers, each offering is classified as promptable or non-promptable. That classification sets which end customers the offering can serve with EFS, and it also sets how many user profiles the offering needs.

The classification applies offering by offering. If the company has both a résumé-sorting offering and an interview-prep offering built on Claude, it determines the classification of each one, then works out the servable end customers and the user profile count for each.